Two engineers read through every line of their ski-rental fitting assistant, which uses the MCP connector, and found no more places where old turns get rewritten. They want evidence beyond reading, and production is still on Claude Opus 5.5.

The prefix check test is meant for this. It catches missed edits that would fail the prefix check, in which the Claude API confirms that the `system` prompt, `tools`, and messages before a returned `thinking` block haven't changed. On Claude Opus 5.6, failing that check returns a 400 error by default.

The team can begin by running the test on Claude Opus 5.5, but that run has two gaps. It doesn't cover progress updates, the `thinking` blocks holding text between tool calls, and it doesn't cover MCP tool lists. A run on Claude Opus 5.6 is still needed.